Skills in a Claude Tag skills repository reach every channel under the scope they are attached to. A skill is a set of instructions for a tool or process, and the skills repository is the synced git repository that holds them inside plugins. Once a change is pushed to the default branch and the marketplace syncs, the next thread in any covered channel uses the updated skill. Channel memory is the place for anything meant for a single channel.